Anyone building a server against Model Context Protocol (MCP) specification version 2026-07-28 has to answer discovery queries about supported versions, capabilities and identity, even though some clients will never send one. The requirement is asymmetric: implementation is a MUST for the server, while the client decides whether to ask. A client author can generally go straight to other requests, although stdio clients that also support legacy `initialize` servers SHOULD probe first. The method that carries this split is `server/discover`.